**I'd love to try driving Autodesk Fusion from Claude this weekend. What do I need to have in place before it will work?**

Three things are required for the Fusion MCP server, the piece that connects Claude to a live Autodesk Fusion session. First, Fusion must be installed and running locally; if you don't have it yet, you can download it from https://www.autodesk.com/products/fusion-360/overview. Second, the MCP server must be enabled in Fusion, which you do under Preferences > General > API > Fusion MCP Server. Third, Claude Desktop must be installed and configured with the correct port. Note that having Fusion installed covers only part of the first requirement, since it also has to be running.